Rafael supervises three analysts and has one evening to review a memo and spreadsheet that Claude produced from a company's filings. He starts checking every cell and label with equal care and realizes he will run out of time before reaching the conclusions.

The workable rule for checking Claude's financial analysis is to match verification effort to the cost of being wrong. A variable name in the model can pass on a skim. A claim that changes the valuation needs to be traced back to its source. So Rafael moves quickly through the labels and slows down at a finding that pushes earliest revenue out past management's guidance. For that claim he opens the cited 10-K page and the 10-Q line behind it, and he can also ask Claude to quote both passages and walk through its inference step by step.